Operators who bring their own authorization service to self-hosted Claude Managed Agents have one more item to handle when they provide a file store and enable the preview Files API. Their service needs rules about files. The actions that those rules must address share the `file:` prefix, and two examples are `file:attach` and `file:get`. Writing rules for just that pair may leave gaps, since they're only samples of the `file:` actions. The requirement applies to deployments that run such a service of their own.